**Q: I've used Claude Code for a long time and want several agents working at once, but the job depends on services that only my workstation can reach. What should I use?**

Agent view in Claude Code fits that case. It lets you run and track several sessions on your own machine, which suits work that needs tools or services only your machine can reach.

Compare that with Projects, in public beta on Pro, Max, Ultra, Team, and Enterprise plans. There Claude starts a thread for each task, and each thread is a cloud session unless you let Claude run it on your computer. What a cloud thread can reach on the network is set by its cloud environment.